**Where do I find my organization's MCP tunnel in claude.ai?**

*We're on Claude Enterprise and I was asked to look at our MCP tunnel's status. I've clicked around claude.ai for ten minutes. Where does it live, and who can open it?*

Go to **Organization settings > Tunnels** in claude.ai, or open https://claude.ai/admin-settings/tunnels directly, and select the tunnel from there. In Claude Enterprise, that page is opened by someone with the Owner or Primary Owner role. If you hold neither role, ask an Owner or the Primary Owner to open the tunnel's page and tell you what it shows, such as a **Ready** or **Needs certificate** status.